# How to plan a session listing: whole organization or specific users

The Compliance API lets reviewers at Claude Enterprise organizations, and only those organizations, read session transcripts for uses such as eDiscovery (electronic discovery) exports and data loss prevention (DLP) enforcement. A session is one conversation with Claude. Its transcript is the sequence of user prompts, assistant responses, and tool calls with their results. What you must prepare depends on how wide the listing is.

## Organization-wide

Nothing has to be set up first. If your integration already reads chats, files, and projects through the Compliance API, reuse its Compliance Access Key, which has the `read:compliance_user_data` scope that the session endpoints require. You need no additional key, scope, setting, or client update.

1. List `/v1/compliance/apps/sessions/local` for sessions that ran on users' machines.
2. List `/v1/compliance/apps/sessions/remote` for sessions that ran in the cloud in Anthropic-managed environments.

## Specific users

The two families differ here.

1. Get the user IDs from the List organization users endpoint.
2. Use those IDs to filter the remote session list.
3. Do not expect the same step to work for local sessions. The local list has no user filter, so a plan that says "request only this user's local sessions" cannot be carried out as a filtered list call.

| | Local | Remote |
| --- | --- | --- |
| Organization-wide listing | No prerequisite | No prerequisite |
| Filter by user | Not available | Available, with user IDs |
| Access | Read-only | Read-only |

Because both families are read-only, a listing or export job can retrieve sessions but cannot change them through these endpoints. Coverage of some products is in beta.